**Troubleshooting Multi-Reference Generation in QuickDesign**

The QuickDesign skill for Claude, part of the anthropics/claude-plugins-community repository, lists five common mistakes made when passing several reference images to nano-banana-2 (image edits) or Seedance 2.0 R2V (reference-to-video). References are attached with `--reference-image` and labeled `@Image1`, `@Image2` and onward.

**The avatar was submitted twice.** Using the same person as `@Image1` and again as `@Image2` is an attempt to reinforce identity that does not work. The skill says it just confuses the model. The fix is a single identity reference.

**The product is both described and attached.** A long written description next to a product photo in `@Image2` weakens the photo, because verbose prose dilutes the reference signal. The fix is to pick one: let the reference handle the product and limit the prose to action and setting.

**The prompt never uses the labels.** Several attached images give the model no instruction about how to use them. The fix is an explicit sentence such as:

```
"@Image1 holds @Image2 / @Image3 in her right hand."
```

**Only one product photo was used although the user sent more.** Claude is told to check the uploads before drafting the prompt, not after. Three product angles from the user means three product angles in the command.

**The result looks like a new AI image rather than the avatar.** The likely cause is the prompt's first verb. An opening like "Compose a vertical 9:16 frame..." makes nano-banana-2 regenerate a fresh frame instead of editing the avatar, even when multiple references are present. For UGC (user-generated-content style) work, the fix is an edit-style opening:

```
Edit @Image1: add ...
```